Sharing a customer-managed encryption key (CMEK) between organizations on Claude Platform or Claude Enterprise changes what the key carries. A key is tied to an organization by its Anthropic organization ID, so a shared key carries the ID of each organization that uses it. The IDs go in a key policy condition, a label, or a tag, depending on the key management service (KMS).